Where should the one-time setup script run? A developer at a dance-school franchise has a Python script that reads the class-roster tools from an internal Model Context Protocol (MCP) server and creates an agent in Claude Managed Agents (beta). His first idea was the sandbox worker's machine.

The script authenticates with the Claude API key (`ANTHROPIC_API_KEY`), so it belongs wherever agents are created, not on the worker host.

```python
async with (
    streamable_http_client(MCP_SERVER_URL) as (read, write, _),
    ClientSession(read, write) as mcp_session,
    AsyncAnthropic() as client,
):
    await mcp_session.initialize()
    listed = await mcp_session.list_tools()
    custom_tools = [
        {
            "type": "custom",
            "name": tool.name,
            "description": tool.description or tool.name,
            "input_schema": cast(Any, tool.inputSchema),
        }
        for tool in listed.tools
    ]
    agent = await client.beta.agents.create(
        name="Roster agent",
        model="claude-opus-5-6",
        tools=[
            {
                "type": "agent_toolset_20260401",
                "configs": [
                    {"name": "web_search", "enabled": False},
                    {"name": "web_fetch", "enabled": False},
                ],
            },
            *custom_tools,
        ],
    )
```

`streamable_http_client` needs `mcp` 1.24 or later. These declarations lack a `permission_policy`; since custom tools default to `always_allow`, he should add one to each.